**Q: My understanding is that every subagent sequence seen in production had a matching eval task in the support-desk as-tool plan. Is that so, and how was it checked?**

That's correct. The plan in `anthropics/single-agent-loop-kit`, audited on 2026-10-09, looked for chains (sequences of subagents handling a request) that had no task by running:

```
chain_coverage.py --exclude router
```

It found none, so all nine production chains had a task. One of them, `diagnostics -> orders -> shipping`, was covered by task t12, which graded both ends: the error code from diagnostics, and the October 6 delivery ETA. Only shipping has that ETA, and getting it needs the tracking id from orders to survive the handoff.